**I hit my weekly limit on Claude Pro. Can I switch models to get around it?**

*I thought each model had its own weekly pool.*

Switching won't help, because the Claude Pro plan's weekly usage limit applies across all models. Pro has two standard limits to keep in mind: a five-hour limit, also called the session limit, and that weekly limit. The weekly one resets at a fixed time assigned to your account, and Settings > Usage shows your next reset time. Anthropic may also apply additional limits at its discretion, such as limits on model and feature usage.